**Lab exercise: a small admin console with the Anthropic C# SDK**

In this exercise you sketch a command-line tool for a team that uses the Claude API from C#. The variable `client` is an `AnthropicClient` from the `Anthropic` namespace.

**Task 1: `models list`.** Print the identifier of every available model.

```csharp
var page = await client.Models.List();
await foreach (var m in page.Paginate())
{
    Console.WriteLine(m.ID);
}
```

`List()` returns a page object, and `Paginate()` walks all results across pages, so the loop needs no paging logic of its own. It is consumed with `await foreach`. The property is spelled `ID`, with both letters in capitals.

**Task 2: `models show`.** When the user already has an identifier, skip the listing and fetch that one model.

```csharp
var one = await client.Models.Retrieve("claude-opus-5-6");
```

The ID is passed as a plain string. Both Models API calls sit under `client.Models`, outside `client.Beta`.

**Task 3: plan an `agents` command.** The team also wants the tool to cover Managed Agents. Before writing any code, note where the SDK puts that product. Managed Agents is in beta, and the C# SDK supports it through `client.Beta.Agents`, `client.Beta.Sessions`, `client.Beta.Environments` and related namespaces.

**Check yourself.** Which call suits a menu of all models, and which suits a single configured ID? `client.Models.List()` with `Paginate()` fills the menu, and `client.Models.Retrieve` handles the single ID. Which command needs a `Beta` path? Only `agents` does.